**Questions educators ask about Lesson 4 of AI Fluency for Educators**

*What does the lesson cover?*
"Applying AI Fluency to learning materials and assignments" is the fourth lesson of this Claude Academy course. Educators learn to create teaching materials with an AI assistant, ranging from lecture slides to assessments, by applying the 4D framework of Delegation, Description, Discernment and Diligence.

*Is the goal to prepare materials faster?*
Time savings are real, but the lesson treats them as secondary. It asks educators to focus on coherence and quality, not just efficiency. Good results are materials that build coherently, align with objectives and express the educator's own pedagogical vision.

*My students can use AI as well. Does the lesson deal with that?*
Yes. It addresses the challenge of maintaining academic integrity when students also have access to AI, and it emphasizes that fluency helps educators design assessments that promote authentic learning.

*How do I earn the completion badge?*
The lesson that follows Lesson 4 offers a short quiz through which you earn a completion badge.

*Which course should I take for more practice with the 4Ds?*
Take AI Fluency: Framework & Foundations, which offers extended practice across all contexts. Completing it earns a completion badge that you can show to colleagues and administrators.

*Which course helps me bring AI Fluency to my students?*
Teaching AI Fluency is the Claude Academy course for that purpose.